A summary of a study leaves some detail out, and a researcher may want to see the original protocol, the attached files, the results or the visualizations for an experiment. Claude supports this by supplying a click-through address to the record when it works with a connected Benchling workspace. These addresses are Benchling notebook URLs, and one example is `benchling.com/entry/bfi_ZWJIMRJbt`.